**How a teacher turns class notes into an activity with the Quizlet plugin for Claude**

These steps follow the teaching use that the Quizlet listing in the Claude marketplace describes.

1. **Add the plugin.** The Quizlet page in the Claude marketplace, tagged "Flashcards, instantly", has an "Add to Claude" link.

2. **Choose the material.** The plugin works from any prompt, file or set of notes. A teacher could supply the notes for a lesson, provide a file, or simply name a topic in a prompt.

3. **Ask for a flashcard set.** The request is made inside Claude, and the set can be on any topic. The listing says that once the user has asked, Quizlet handles the rest. The plugin's two tools are named `generate-flashcards` and `get-flashcards-generation-status`.

4. **Review the cards.** In the sequence that the listing gives for teachers, reading through the generated flashcards comes before using them with a class.

5. **Make the activity.** After the review, the teacher turns the flashcards into an activity. According to the listing, the activity is free, it can be done either in class or at home, and the conversion takes seconds.

A history teacher, for instance, might give Claude a set of notes on a unit, request flashcards, read over what comes back, and then decide whether the class will work through the activity during the lesson or at home.